**Worked example: editing a recorded talk with AI Producer by OpusClip**

Suppose a teacher has filmed herself explaining a topic to the camera and wants to turn the recording into a finished video. This format is called a talking-head video, and it is the kind of video that the AI Producer by OpusClip plugin is made for. The steps below follow the order given in the plugin's listing in the Claude marketplace (claude.com/marketplace/plugins/ai-producer-by-opusclip).

1. **Upload the footage.** The teacher supplies her recording, which is the material for everything that follows.
2. **Direct the edit in chat.** She writes what she wants done. According to the listing, her directions can cover cuts, captions, reframing and motion graphics. She might ask for a false start to be cut, for captions to be added, for the shot to be reframed, and for a motion graphic, meaning an animated visual element, to accompany a key point.
3. **Open the AI Producer preview.** With her directions given, she moves to the preview, which the listing names as the place for the last step.
4. **Refine or export.** The listing calls the video editable, so she has two options in the preview. She can refine the video further, or she can export it.